**Q: Writing my own CMake file for a Zoom Meeting SDK app on Linux. Which libraries and link paths does the template use?**

In the partner-built Zoom plugin for Claude (anthropics/knowledge-work-plugins), the Meeting SDK Linux reference has a CMakeLists.txt template whose executable, meetingSDKDemo, links against the GLib and GIO libraries, gcc_s, gcc, meetingsdk, glib-2.0, curl and pthread. Besides the GLib and GIO library directories, its link directories cover three SDK paths: lib/zoom_meeting_sdk, its qt_libs subfolder, and qt_libs/Qt/lib below that.

```cmake
link_directories(${GLIB_LIBRARY_DIRS} ${GIO_LIBRARY_DIRS})
link_directories(${CMAKE_SOURCE_DIR}/lib/zoom_meeting_sdk)
link_directories(${CMAKE_SOURCE_DIR}/lib/zoom_meeting_sdk/qt_libs)
link_directories(${CMAKE_SOURCE_DIR}/lib/zoom_meeting_sdk/qt_libs/Qt/lib)

target_link_libraries(meetingSDKDemo ${GLIB_LIBRARIES} ${GIO_LIBRARIES})
target_link_libraries(meetingSDKDemo gcc_s gcc)
target_link_libraries(meetingSDKDemo meetingsdk)
target_link_libraries(meetingSDKDemo glib-2.0)
target_link_libraries(meetingSDKDemo curl)
target_link_libraries(meetingSDKDemo pthread)
```